An exporter at a pharmacy wholesaler copies the custom roles from its Claude Enterprise (claude.ai) organization into an internal wiki. The first batch arrives, and the response includes a `next_page` string the developer cannot make sense of. He considers decoding it to work out an offset.

The string is an opaque cursor, a token meant to be returned exactly as received. Group and custom-role lists in the Admin API use it in place of the ID-based paging of member and invite lists. The exporter takes `next_page` from the response and passes it, unchanged, as the `page` parameter of the following request:

```
GET /v1/organizations/rbac_roles?page=<next_page>
```

It repeats this until `next_page` comes back `null`, which marks the end. `GET /v1/organizations/rbac_groups` is paged the same way.